The `user` role in a Claude Compliance API local session transcript covers more than typed prompts. In these records of Claude Enterprise sessions on users' machines, project instruction files such as `CLAUDE.md` are presented as ordinary user-role content. Skill content is present only when the client sends it as message content, and nothing sets it apart from other user text.